**`type`, `id` and `processed_at` in streamed Managed Agents events**

`type`, `id` and `processed_at` are fields of the JSON on each `data:` line of the Claude Managed Agents server-sent events (SSE) stream (beta, `managed-agents-2026-04-01`). The `type` value matches the event type on the `event:` line above it, and the `id` begins with `sevt_`. A typical stream runs through three events in this order:

```
event: session.status_running
data: {"type":"session.status_running","id":"sevt_...","processed_at":"..."}

event: agent.message
data: {"type":"agent.message","id":"sevt_...","content":[{"type":"text","text":"I'll review..."}],"processed_at":"..."}

event: session.status_idle
data: {"type":"session.status_idle","id":"sevt_...","stop_reason":{"type":"end_turn"},"processed_at":"..."}
```